For $100 per member per month on annual billing, or $125 per member per month on monthly billing, a US organization on the Claude Team plan can give a member the higher-usage seat type, called a Premium seat. Taxes are not included in either number. Outside the US, the price, the currency and the way tax is handled depend on the region, and Anthropic may revise plans and prices at its discretion.